**Can I discourage Claude from grouping tool calls that rely on each other, without switching parallel calls off?**

Yes, through the system prompt of your Claude API request. Add this sentence:

```text
Only batch tool calls that are independent of each other.
```

A batch here means several `tool_use` blocks, Claude's tool requests, in one assistant turn. The instruction reduces how often dependent calls show up together. Since it lowers the frequency without being a guarantee, keep handling for the remaining cases. You can run the batch sequentially, stop at the first failure, and return `is_error: true` for calls you skipped. Or you can run it in parallel and return `is_error: true` with the natural error message when a call's prerequisite hadn't finished.